**Q: My understanding is that a per-tool entry in an MCP toolset wipes out the set's defaults for that tool. Correct?**

That's mistaken: values merge field by field. In Claude's MCP connector (beta, Messages API), the `mcp_toolset` object in `tools` works out each setting from three layers, highest priority first:

1. The tool's own entry in `configs`
2. The set-level `default_config`
3. The system defaults (`enabled: true`, `defer_loading: false`)

A higher layer wins only for the fields it actually sets, and anything it leaves out comes from the next layer down. Suppose `default_config` is `{"enabled": false}` and a tool's entry is `{"defer_loading": true}`. That tool ends up deferred through `configs` but still disabled, since its entry never mentions `enabled` and the value falls through to `default_config`.